**Claude for visual brand materials**

Claude can generate visual brand materials such as business cards, flyers and other marketing pieces. Three abilities make this possible: Claude reads images, processes design references and writes code. Given a user's branding guidelines, it produces files that follow those guidelines, and the results are ready either to send to a printer or to edit further.